Hiding reasoning text in a Claude Messages API stream doesn't remove the thinking events. With the thinking display setting at `"omitted"`, or at the beta value `"updates"`, a block containing reasoning sends one or more deltas with nothing in the `thinking` string before the `signature_delta` that carries its signature. Blocks that go on to show text may open the same way, so the first delta doesn't reveal whether text will follow. These blank events have the ordinary type `thinking_delta`.